Each Friday, a project controller copies the status report that Claude wrote into the team's SharePoint site by hand. With Claude Desktop on 3P 20.10192.0 or later, Claude can save it there. The administrator sets `mcpFileUploadsEnabled` to `true` in the managed configuration, and Claude can then save files of up to 10 MB each to OneDrive and SharePoint.

One of two servers must be in `managedMcpServers`, the list of deployed MCP servers: the remote Microsoft 365 connector that Anthropic hosts, or a server the organization hosts with Anthropic's `sharepoint_upload_file` or `sharepoint_update_file` tool.

Where the key is already `true`, this begins as soon as a device updates. The key is off by default, and it doesn't work in a HIPAA-ready organization on the Enterprise Admin Console or in Code sessions on an SSH host.